When a bad build of its volunteer-scheduling add-on reaches staff, a food bank network wants a one-command rollback instead of a hunt through admin screens. The script should switch everyone to the earlier build and then print which build is live.

The switch is a write in the Plugins API (Claude Enterprise organizations only): `POST /v1/organizations/plugins/{plugin_id}` chooses the version members are served. It requires the `write:plugins` scope, as do creating plugins or versions, deleting plugins, setting or removing installation settings (who can use a plugin), and setting a marketplace's default.

The printout is a read, `GET /v1/organizations/plugins/{plugin_id}`, and `write:plugins` grants no reads. Like any pipeline that uploads a plugin and then reads it back, this script should hold `read:plugins` too. One Enterprise Admin API key can carry both scopes.